Code that handles failures when creating a federation rule through the Claude API has two kinds of error to cover. The first is the set of general HTTP errors, which every method may return. The second is a code particular to the beta endpoint `POST /v1/organizations/federation_rules`, for example `sandbox_egress_restricted` (HTTP 403). To find that particular code, open the `error` object in the response body, then its `details` object, and read `error_code`; the full path is `error.details.error_code`.